**`resumption-2026-10-08`: beta header and supported models**

`resumption-2026-10-08` is the beta header for Resumable Messages on Claude Platform, including its refusal handling, in which another model can take over a turn that Claude refused. The feature is in beta and supports these 14 models:

- `claude-fable-5-2`, `claude-fable-5-1`, `claude-fable-5`
- `claude-mythos-5-2`, `claude-mythos-5-1`, `claude-mythos-5`
- `claude-opus-5-6`, `claude-opus-5-5`, `claude-opus-5`, `claude-opus-4-8`
- `claude-sonnet-5-6`, `claude-sonnet-5-5`, `claude-sonnet-5`
- `claude-haiku-5-5`